**In a Claude Code cloud session, a plugin synced from claude.ai has the same name as one I installed myself. The synced copy replaces mine, doesn't it?**

No. As of Claude Code 2.1.239, a plugin synced from claude.ai never overrides a same-named plugin that you installed. In cloud sessions, synced plugins are displayed as `name@synced`, and that suffix lets you tell the two apart. The suffixed name also works with the plugin commands, so you can switch the synced copy on or off:

```bash
claude plugin enable <name>@synced
claude plugin disable <name>@synced
```

Replace `<name>` with the plugin's name.